**Where do access transparency events show up, and who can read them?**

*Pretty new to Claude Platform on AWS. A colleague mentioned "access transparency events." Which API returns them, and what does my role need?*

They are part of the Activity Feed, the organization-wide audit log in the Compliance API. You read it with `GET /v1/compliance/activities`, and the IAM action that authorizes this route is `ListComplianceActivities`.

Two conditions have to be met. Your role needs the action on `Resource: "*"`, because it is account-scoped and a workspace ARN has no effect. Your organization must also have set up the Compliance API, and until it has, the route returns an error. If your role uses a managed policy with the `List*` wildcard, it already includes the action.